**Beginner question: the admin's part in the Anthropic portal is finished. Where do I go in AWS to switch on ZDR without the command line?**

Sign in to the same AWS account and reopen **Trusted access programs** in the Amazon Bedrock console (https://us-east-1.console.aws.amazon.com/bedrock-runtime/trusted-access-programs). After Anthropic approves the account, the card displays **Opt in**. Click it, and then click **Opt in** a second time to confirm.

Check one thing before clicking: all traffic that isn't eligible for zero data retention (ZDR) must already be out of this account. Approval can take a few minutes after the terms are accepted, and a wait of more than an hour is a reason to contact your Anthropic account team. If the page doesn't show the button, use the AWS CLI.